Why would a cost-cutting plan try a stronger model near the start? A developer on a math-worksheet grader built with Claude asks this after a colleague proposes it. Her habit from earlier projects was to touch the model only when everything else was exhausted. This project, though, has an eval: hundreds of worksheets with known correct grades.

The eval changes the order. Each pairing of a model with an effort level is a cell on a model × effort surface, and a stronger model at lower effort can be the cheaper cell. With an eval, she can detect that by measuring quality alongside cost, so an eval-driven cost search explores model and effort early.

Her old habit is right when there is no eval, because a model swap is then the riskiest change. During the exploration, she should re-verify prompt-cache health after every model or effort step.